An instructional coach supports science teachers from kindergarten through senior year. He asks whether a planning tool treats a first-grade lesson and an eleventh-grade lesson as the same template with different vocabulary.

The `k12-lesson-plan-creation` skill in Anthropic's anthropics/k12-teacher-skills repository does not. Its science reference makes grade band the primary structural branch of a lesson: Claude determines the band from the grade level and applies the matching structure before drafting. There are four bands:

- **K–2**: concrete phenomena, teacher-facilitated sensemaking, oral and drawn models.
- **3–5**: a transitional band in which written Claim-Evidence-Reasoning (CER) begins, with mechanistic models and simple data analysis.
- **6–8**: integrated across disciplines, with quantitative reasoning and formal argumentation.
- **9–12**: mathematical modeling, extended investigations, and societal/ethical dimensions.